**`installedUpdateEnforcementEnabled` on Windows**

`installedUpdateEnforcementEnabled`, set to `true` alongside `disableAutoUpdates` in a third-party (3P) deployment, makes Claude Desktop restart itself into a newer version that IT installed. On Windows the restart covers installs from the `.msix` package. Claude Desktop closes and switches to the newest version on the device, and Windows may then open it. The app can also stay closed. If Windows doesn't open Claude Desktop, scheduled tasks and other background work stop until someone opens it, so plan for that when the configuration reaches Windows devices.